**OAuth access token**

An OAuth access token is a temporary secret that identifies one person. When an MCP server uses OAuth for sign-in, Claude sends this token with every request to the server. Claude gets the token after the person signs in through the identity provider, which is the service that manages your users' accounts. Unlike an API key, which all members share in the Claude app on Team and Enterprise plans, the access token tells the MCP server which individual is using Claude.